Data Access logs and Admin Activity logs are the two Cloud Audit Logs types used by Claude Models on Google Cloud (Anthropic managed), and every API route belongs to one of them. Data Access logs cover most routes: messages, batches, files, skills, models, and Claude Managed Agents resources such as credential vaults are all included. They are off by default. Admin Activity logs, which are always on, cover the encryption key routes along with some other organization-level routes.